A controller has just taken over the books of a crypto fund. She needs to know which method the organization uses to cost its token sales, and whether any date range follows a different method.

With the TRES Finance plugin for Claude Code, the tres-cost-basis skill answers this through the GraphQL query `getCostBasisStrategyByDate`:

```graphql
query GetCostBasisStrategyByDate {
  getCostBasisStrategyByDate {
    response {
      strategyPeriods {
        startDate
        endDate
        strategy
      }
      defaultStrategy
    }
  }
}
```

The `response` holds two things. `defaultStrategy` is the organization's default cost basis strategy, such as `FIFO` or `LIFO`. `strategyPeriods` lists the date-specific overrides, and each period has a `startDate`, an `endDate` and a `strategy`. The skill tells Claude to present both the default and any period overrides clearly, so the controller sees the general rule alongside its exceptions.